Employment At-Will is a clause in the job-post-builder offer letter template of Anthropic's Small Business plugin. It says employment with the company is at-will, meaning that either the employee or the company "may terminate the employment relationship at any time, with or without cause or advance notice." The clause is not automatic: a note above it says to include or delete it depending on jurisdiction and employment type.